Four Zoom integrations, built at different times, now belong to one maintenance lead, Grace, who cannot remember which combinations of library version and setup each one runs. The Rivet SDK skill in the partner-built Zoom plugin for Claude recommends a local compatibility table for Zoom Rivet with four dimensions:

```
rivet_version x modules_used x auth_flows x receiver_type
```

The columns record the Rivet version, the modules in use, the authentication flows and the kind of receiver. Other findings in the skill show how these interact: auth patterns are distinct by module, User OAuth behavior depends on the receiver, and `AwsLambdaReceiver` has limitations that must be handled explicitly. Grace can give each integration a row with those four values, keep the table locally with her team's projects, and consult it when any one value is about to change.